A mount note and a `description` together tell an agent in Claude Managed Agents about its memory store, the beta collection of text documents that lasts across sessions. The mount note covers location: when a store is mounted as a directory in the session's sandbox, a note describing that mount is added to the system prompt automatically. The `description` covers content: you set it when creating the store, and it is passed to the agent. On Amazon Bedrock, stores are reached through service-run memory tools rather than a mounted directory.